A developer working in the terminal may want to search code semantically, match it by keyword or regex, read commit and diff history, navigate to symbols, trace references, or run Sourcegraph's Deep Search. Claude Code can offer each of these in the terminal when it is linked to the developer's Sourcegraph instance over MCP. That link is supplied by the Sourcegraph plugin from the Claude plugin marketplace.